**Claim path and direct path in `cma-dispatcher`**

The claim path of `cma-dispatcher`, the Kubernetes dispatcher for CMA sessions, exists on Agent Sandbox `v1beta1` alone. There the dispatcher creates a SandboxClaim naming `spec.warmPoolRef`. The direct path involves no warm pool. The dispatcher creates a running Sandbox from the template with `shutdownPolicy: Retain`, and the fetch container reads a fresh nonce Secret that the Sandbox owns. Such a Sandbox carries the same `anthropic.com/session-id` and handoff annotations a claim would, so the dispatcher's loop treats it as its own session handle.